Falling unit cost and rising total cost is what Anthropic expects from security scanning of its code. The total grows as code velocity rises, since most scanning approaches, agentic and deterministic alike, are consumption based. The expected drop in unit cost rests on Anthropic's anticipation that models will go on improving at coding, as they have over the past few years. Teams in general will need to choose a coverage level that suits them, writes Deputy CISO Jason Clinton in "How Anthropic secures its AI-native software development lifecycle" (July 2026).